A developer at a travel agency wanted to restrict which sites the itinerary agent could open. She sent an update containing just the edited built-in toolset entry. Two surprises followed: in new sessions the agent had lost its custom booking lookup tool, and sessions already open kept the old, looser settings.

Both come from how an agent update works in Claude Managed Agents (beta). The update replaces the entire `tools` array (`Tools` in the C# and Go SDKs), so any entry left out is gone. She needs to resend the `agent_toolset_20260401` entry together with the custom tool and every other entry she wants to keep.

The second surprise is about reach. An agent update applies only to new sessions. After changing the agent, she should also check deployments, other agents that list this one, and existing sessions, because each of those needs its own update.